`tool_use` and `tool_result` are the two content block types that carry a tool exchange on the Claude API, and they move in opposite directions. A `tool_use` block comes from Claude: it appears in the response and holds the tool's name, a unique `id` and the structured `input`. A `tool_result` block comes from the developer: the application executes the tool itself and sends the output in the next request. In Python, with `block` as the received `tool_use` block and `result` as the tool's output, the reply is built like this:

```python
{
    "type": "tool_result",
    "tool_use_id": block.id,
    "content": json.dumps(result),
}
```